**How to submit someone else's work to the Anthropic SDK for Rust**

The Individual Contributor License Agreement v2.2 for the Anthropic SDK for Rust, kept as CLA.md in anthropics/anthropic-sdk-rust, has each contributor represent in section 5 that every Contribution is their original creation. A Contribution means original work intentionally submitted to Anthropic, PBC for inclusion in, or documentation of, its products. Work written by somebody else follows a different route, which section 7 (Third-Party Work) describes.

1. Keep the outside work apart. Submit it to Anthropic separately from any Contribution of your own.
2. State where it came from, giving the complete details of its source.
3. Give complete details of any license or other restriction on it that you are personally aware of. Related patents, trademarks and license agreements all count, and the list is not limited to those.
4. Mark the work conspicuously with this wording, which has a place for the third party's name:

```
Submitted on behalf of a third-party: [named here]
```

Your obligations under the agreement continue afterward. Section 8 (Notification) commits you to informing Anthropic if you learn of facts or circumstances that would make your representations inaccurate in any respect. The wording covers any inaccuracy and sets no minimum size for it.

For the work that is your own, section 6 (Support and Warranties) sets the warranty terms. Unless applicable law requires it or you have agreed to it in writing, you give no express or implied warranty or condition on your Contributions, which are provided "AS IS". The disclaimed warranties include, without limitation, non-infringement, title, fitness for a particular purpose and merchantability.